**Q: We provision Claude Enterprise accounts through SCIM, and a few colleagues recently got new email addresses in our identity provider. Is there anything to watch before the seat migration?**

Yes, watch both your user list and those emails. Before the migration from Standard and Premium seats to Claude Enterprise seats, confirm that all of your Claude Enterprise users are listed in your identity provider (IdP). Once SCIM is enabled, the IdP is the source of truth for user accounts. Claude accounts are associated with user emails, so a person whose email has changed in the IdP could lose Claude access. The colleagues you mention are the ones at risk of that.